**`/vendor-review` with a knowledge base connected**

The `/vendor-review` skill in Anthropic's Operations plugin (anthropics/knowledge-work-plugins) does extra work when a knowledge base connector is available, written in the skill as the placeholder `~~knowledge base`. In that case it searches for existing vendor evaluations, contracts and performance reviews. It also pulls procurement policies and approval thresholds. These steps depend on the connector being connected.